**How to check a response against the `budget-impact` command**

`budget-impact` is a custom slash command in the chief of staff agent, an example among the Claude Agent SDK recipes in anthropics/claude-cookbooks. Its definition lives at `claude_agent_sdk/chief_of_staff_agent/.claude/commands/budget-impact.md`, where the front matter describes its job as "Analyze the financial impact of a decision on budget, burn rate, and runway". The prompt spells out what a response should contain, so a reader can compare an analysis against it step by step.

**Step 1: Check the content.** The command lists six items under the heading line "Provide a comprehensive analysis including:".

```
1. Total cost (one-time and recurring)
2. Impact on monthly burn rate
3. Change in runway (months)
4. ROI analysis if applicable
5. Alternative options to consider
6. Risk factors
```

Confirm that the cost covers one-time and recurring spending. Burn rate, the pace of spending, should be treated monthly, and runway, how long the money lasts, should be given in months. The ROI (return on investment) item is the only one of the six that carries a condition, "if applicable".

**Step 2: Check the form.** The closing instruction begins "Format the response with clear sections and specific numbers." An analysis that says only that costs will rise, without figures, falls short of this. So does one written as a single undivided block.

**Step 3: Check the ending.** The last sentence of the prompt is "Include a final recommendation." Listing alternatives and risks does not complete the request, because Claude is also told to make a recommendation.